A newly qualified lawyer is weighing a job inside a company and asks where that kind of role may be heading. Ross McNairn, CEO of the legal technology company Wordsmith, offered a prediction in Anthropic's customer case study: "We think that in-house legal is effectively going to become the tendrils that spread through the entire company and accelerate every single team." He explained it with a hypothetical: "Imagine if you had a lawyer on demand, instantly available whenever you needed them, that was personalized perfectly and controlled for your company." His estimate of the effect was that "The role of legal could be 100x more impactful than they currently are." These statements are McNairn's forecast about in-house legal work, and the 100x figure describes a possibility.